`client.Beta.Environments.List` and `client.Beta.Environments.Get` are the Anthropic Go SDK methods for reading Claude Managed Agents environments, the configurations that sessions reference through `EnvironmentID`. `List` returns the environments and takes a `BetaEnvironmentListParams` value. `Get` retrieves a single environment, identified by the ID passed after the context, and takes a `BetaEnvironmentGetParams` value. Both params structs can be empty.

```go
environments, err := client.Beta.Environments.List(ctx, anthropic.BetaEnvironmentListParams{})

env, err := client.Beta.Environments.Get(ctx, environment.ID, anthropic.BetaEnvironmentGetParams{})
```